**What triggers an automatic pause, and does it expire?**

*I assumed risk detection in self-hosted Claude Managed Agents stops an agent at its first bad session and lets it restart after a cooldown.*

Neither part is right. Automatic pause is an option in risk detection, the feature in which Claude reviews agent sessions. With it turned on, the server pauses an agent when a check finds three or more high-risk sessions in 24 hours, so a single high-risk session doesn't meet the threshold. The pause doesn't lift on a timer either: the agent remains paused until an administrator resumes it. If you want to act on a flagged agent without waiting for the threshold, you can pause it yourself.